`session.status_idle` with `stop_reason: budget_reached` is the last of the events that report a budget pause on a Claude Managed Agents stream. The event immediately before it is always `session.usage`, a snapshot of the session's cumulative usage and tracked list cost. Earlier still come the `session.thread_status_idle` events, one per thread as it pauses. A client that has read this idle event has therefore already received the usage snapshot.